**What's the Python path for federation issuers?**

*The HTTP route says `federation_issuers`, so I typed `client.organization.federation_issuers` in the Anthropic Python SDK. Is that the correct attribute?*

The SDK splits the name into two levels: `client.organization.federation.issuers`. From there, `create(**params)` sends POST /v1/organizations/federation_issuers, `retrieve(federation_issuer_id)` sends GET /v1/organizations/federation_issuers/{federation_issuer_id}, and `update(federation_issuer_id, **params)` sends a POST to that ID path. You get a `FederationIssuer` from each of the three. For the collection, `list(**params)` sends GET /v1/organizations/federation_issuers and returns `SyncPageCursor[FederationIssuer]`.

```python
issuers = client.organization.federation.issuers
issuer = issuers.create(**params)
issuer = issuers.update(federation_issuer_id, **params)
page = issuers.list(**params)
```